**A colleague told me that content capture in Claude Desktop on 3P also sends Anthropic a copy. True?**

Your colleague is mistaken. Content capture is part of the OpenTelemetry export in Claude Desktop on third-party (3P), which sends session activity to your organization's own collector. Captured content is exported only to the `otlpEndpoint` that you configured, and Anthropic does not receive it.

Inference is a different path, and it depends on the provider. On Google Cloud's Agent Platform and Amazon Bedrock, the cloud provider governs data handling. On Microsoft Foundry, Anthropic operates the Claude models and handles conversation data as an independent processor for Microsoft. On the Claude API, Claude Platform on AWS, and Claude Models on Google Cloud (Anthropic managed), conversations are sent to Anthropic.